# Reference card: IDs and secrets for a self-hosted Managed Agents worker

In Claude Managed Agents, a self-hosted environment executes tools in your own container through a worker, which the SDK provides as `EnvironmentWorker`. How the worker gets its IDs and credentials depends on how it is started.

## The environment key

Generate the key in the Console, on the environment's page. It has the form `sk-ant-oat01-...` and is supplied as `ANTHROPIC_ENVIRONMENT_KEY`.

## Always-on worker in Python: values passed explicitly

The key is used twice, as the client's `auth_token` and as the worker's `environment_key`.

```python
import asyncio
import os
from anthropic import AsyncAnthropic
from anthropic.lib.environments import EnvironmentWorker


async def main() -> None:
    environment_key = os.environ["ANTHROPIC_ENVIRONMENT_KEY"]
    environment_id = os.environ["ANTHROPIC_ENVIRONMENT_ID"]
    async with AsyncAnthropic(auth_token=environment_key) as client:
        worker = EnvironmentWorker(
            client,
            environment_id=environment_id,
            environment_key=environment_key,
            workdir="/workspace",
        )
        task = asyncio.create_task(worker.run())
        await task
```

This excerpt omits shutdown handling.

## Single item: values found by fallback

`.handle_item()` (`.handleItem()` or `.HandleItem()` in other SDKs) services one work item that has already been claimed and does no polling. Non-session work items are ignored and force-stopped by the method itself. Values that are not passed in are resolved as follows.

| Value | Fallback |
|---|---|
| Work ID | `ANTHROPIC_WORK_ID` |
| Environment ID | `ANTHROPIC_ENVIRONMENT_ID` |
| Session ID | `ANTHROPIC_SESSION_ID` |
| Environment key | The worker's own `environment_key`, then `ANTHROPIC_ENVIRONMENT_KEY` |
| Per-session secret | `ANTHROPIC_WORK_SECRET` |

Because of these fallbacks, the call takes no arguments inside an `ant beta:worker poll --on-work` container.